An engineer building an admin dashboard for a school district's plugins wants a badge saying whether uploads are being checked for content. He searches the responses for an on/off flag and finds none.

No such flag exists: the Plugins API on Claude Platform has no field showing whether content scanning is turned on. His dashboard should therefore treat each version's scan result as blocking, meaning anything other than `pass` or `warn` withholds the version, unless he knows that scanning is off.

When he does know it is off, a scan normally blocks nothing, and he can go on with the version. The stored result still matters, though. If someone turns content scanning on later, that result counts from then on, so a version that was usable with a bad result can then be blocked.